HTTP 302 and HTTP 303 are the two redirect statuses to use once a person has submitted the permission form in connector sign-up with Claude (beta). Avoid 307, which sends the form's contents on to the client. The last redirect in the flow targets the `redirect_uri` from Claude's authorization request and includes the authorization code that your own server issued, along with Claude's `state`. Send it only if you saved Claude's request less than 30 minutes ago.